**I already have a setup.sh. Do I have to retype it into my Claude Code cloud environment?**

No, you can load the file. A setup script is the Bash script that runs when a new cloud session starts, and you add one to your own environment like this:

1. Add or edit the environment and select the **Setup script** row.
2. Type or paste the script in the box that opens, or select **Choose file** to load a text file such as `setup.sh`.
3. Select **Add environment** or **Save changes**.

**Choose file** accepts a file up to 64 KB. It replaces the box's contents with the file's text, so anything you had typed there is overwritten.